A research agent on the Claude API resolves the same company name several times, occasionally hangs on an unresponsive archive service, and pauses for a logging tool whose output nothing depends on. Each problem has a matching fix in the application: keep and reuse the repeated lookup's result, put a timeout on the archive call, and, if the task permits, shift the logging step out of the path that the agent waits on. Together these make up the latency lever of making slow tools faster.